One Composer command prepares a PHP project to run its own Model Context Protocol (MCP) client and pass the results to Claude:

```bash
composer require "anthropic-ai/sdk" "guzzlehttp/guzzle:^7" "mcp/sdk"
```

The last package is the official MCP PHP SDK, which Anthropic's client-side helpers depend on. For tools that `$client->beta->messages->toolRunner()` will execute, call `BetaMcp::tools($tools, $mcp)`. A prompt message is converted to Claude API format with `BetaMcp::message($message)`. A resource turns into an uploadable file object through `BetaMcp::resourceToFile($resource)`, or into a content block through `BetaMcp::resourceToContent($resource)`.